Before starting deep debugging of a Zoom Contact Center integration on Android, a developer can run a short set of preliminary checks. The Zoom plugin for Claude, found in `partner-built/zoom-plugin` within Anthropic's knowledge-work-plugins repository on GitHub, collects these checks in `skills/contact-center/android/RUNBOOK.md`. Having this file is a recommended convention and not a requirement, since the skill is entered through `SKILL.md`. Its title is the Contact Center Android 5-Minute Preflight Runbook.